**Missing GitHub access or an organization policy stops a run**

GitHub access that leaves out one of a task's repositories and a policy in your Claude organization are the two things to investigate when a Claude Code cloud scheduled task (research preview) is blocked. Verify the repository coverage first, and take the policy question to an Owner of the organization only once GitHub access checks out. The task's **History** reports this case as "The last run was blocked because it couldn't access something it needs, or your organization's policy doesn't allow it."